**Review comments on a draft MCP contributor explainer**

A contributor wrote a short explainer on Model Context Protocol (MCP) community groups. The comments below check it against SEP-1302, the MCP governance proposal on Interest Groups (IGs) and Working Groups (WGs). A SEP is an MCP proposal document.

> "SEP-1302 invented Working Groups and Interest Groups."

SEP-994 introduced both notions as sub-communities for discussion and collaboration. SEP-1302 supplied the formal definitions: the groups' aims, plus how they are created, governed and retired.

> "Join an Interest Group first, because you need one before starting a Working Group or a SEP."

This is incorrect. IG membership is not a prerequisite for either. IG input is a welcome but optional justification for a WG, and IG or WG input is a welcome but optional input to a SEP. Rewrite it as advice: building consensus in an IG is often a good idea when justifying a WG, and citing IG or WG support helps a SEP.

> "The groups are just chat rooms."

That understates their purpose. They are meant to be high-signal spaces for discussion, and to create norms, expectations and single points of involved leadership around concrete deliverables that help evolve MCP. The proposal also positioned them as the foundation for cross-group initiatives, with a calendar of live meetings as its example.

> "SEP-1302 is Final, so it always shows the current rules."

"Formalize Working Groups and Interest Groups in MCP Governance" is a Standards Track SEP by tadasant, dated 2025-08-05, with no sponsor. Final status means it is preserved as a record of the accepted design. Point readers to the current specification and its changelog for authoritative requirements.